A developer maintains the server that screens Claude traffic for a scheduling software company. After the organization changed plans, prompts keep arriving but messages about uploads have stopped, and the upload options are gone from the settings.

A plan restriction on Inference hooks, the Claude Enterprise feature that sends traffic to an AI security server for allow or deny verdicts, can explain this. Organizations on a HIPAA-ready Enterprise plan, and a few other organization types, can't use the file settings for file checks (in beta). Those settings don't show for them. These organizations also can't turn off **Check prompts and tool calls**, the switch that sends each prompt to the server.

An organization that moves to the HIPAA-ready Enterprise plan loses its file checks, and the settings page gives no notice. The developer should find out whether that was the plan change.